**Briefing: where output tokens come from in Claude Code**

*Basis:* Lydia Hallie, "Choosing a Claude model and effort level in Claude Code," claude.com, July 7, 2026.

**The loop.** Answers are not generated all at once. The model predicts a single token (a piece of text), adds it to the end of the sequence, and repeats the full computation to get the next. A response of 200 tokens therefore requires 200 separate passes through the model's weights, the numbers fixed during training. Most of a user's wait time and output cost arise in this loop.

**What the loop emits.** During a Claude Code task, generated tokens fall into three categories:

- Thinking, the reasoning that streams before and between actions.
- Tool calls, which are structured blocks naming a tool like Read or Edit along with its arguments. Claude Code parses and executes them.
- Text to the user, namely the plan, progress updates and the summary at the end.

All three are ordinary output tokens billed at the same rate. Thinking tokens remain in context for the rest of that turn, so when Claude moves on to writing code, its earlier reasoning is part of the input just like a file it has read.

**What moves the total.** The effort level travels to the model inside the request, next to the prompt. Training taught the model how to behave at each level, and that behavior is baked into the frozen weights. On every turn, effort sets how thorough and certain Claude needs to be before treating the task as done. In Hallie's illustration of one prompt at two effort levels, the high-effort path generates roughly 7x more tokens to reach a higher-confidence answer.